**I'm thinking about pitching a new notebook to Anthropic's claude-cookbooks repo and want to prepare. What would a "not quite" reply ask me to think about?**

The repository's `review-issue` command (`.claude/commands/review-issue.md`), which has Claude review GitHub issues and draft responses, contains an example Proposal Decline Response. That template encourages the proposer to consider three questions:

- "What specific Claude API features are you showcasing?"
- "How is this differentiated from existing documentation?"
- "Can users run this self-contained without external dependencies?"

The first concerns which parts of the Claude API the proposed content demonstrates, the second whether it adds something the documentation lacks, and the third whether users can run it with no outside dependencies. The template says the maintainers would be happy to reconsider a proposal reframed around these questions.